A marketing lead at a freight company has noticed that her sales reps' AI-drafted emails, proposals and posts need to read differently from one another, yet still sound like one company. She wants to know what rule could allow both. Brand Voice, a Tribe AI plugin for Claude Cowork kept in the anthropics/knowledge-work-plugins repository, answers with one idea: voice is constant, and tone flexes by context. This is the core mental model of its brand-voice-enforcement skill, written down in the reference file `partner-built/brand-voice/skills/brand-voice-enforcement/references/voice-constant-tone-flexes.md`. Voice, the brand's personality and values, stays the same in every piece of content. Tone, meaning formality, energy and technical depth, is adjusted to the occasion. Under that model her proposals and her posts can differ in tone while the company's character holds.